To see what a Cowork scheduled task did while running in the cloud, a Claude Enterprise reviewer needs the sessions that the task's runs started. Those sessions come back from the remote session list in the Compliance API, called with a Compliance Access Key that holds `read:compliance_user_data`. A user who deletes the task removes those sessions along with it, after which no Compliance API call can restore them.